**What an offline reviewer covers**

An offline reviewer, for Claude Managed Agents (beta), is a job that you run yourself to read each session's events. Having one is optional. If you set it up, the recommended pattern is to run it on a schedule and have it review every session that went idle or terminated, so that each transcript gets read.